`limits`, in a request that sets workspace rate limits through Claude's Rate Limits API (`POST /v1/organizations/workspaces/{workspace_id}/rate_limits/{rate_limit_id}`, Admin API), is an array with at least one `{type, value}` entry. Every entry must name a different limiter type. An integer `value` of zero or more becomes the workspace's override for that type, while types absent from the array stay as they are. Setting these limits is unavailable on Claude Platform on AWS. This body touches only requests per minute:

```json
{
  "limits": [{ "type": "requests_per_minute", "value": 2000 }]
}
```